**Order of events when both thresholds are crossed at once**

At around 330K tokens, after its second batch of document reads, the research agent in the Claude Cookbook demo (March 20, 2026) was past both of its limits. The oldest file reads were removed first, and the conversation left over was then condensed into a summary. The first step was tool-result clearing (`clear_tool_uses_20250919`, trigger 200,000 input tokens); the second was compaction (`compact_20260112`, trigger 180,000). Batch 1 had reached only about 167K, under both numbers, which kept the initial rise visible. These Claude API beta settings were chosen so every primitive would activate in one run and are not production guidance.